**What Delete Plugin removes along with the Plugin**

Delete Plugin (`DELETE /v1/organizations/plugins/{plugin_id}`), part of the Plugins API for Claude Enterprise organizations, has side effects that depend on who owns the Plugin. If the organization owns it, the Plugin's installation settings are deleted with it. If a member owns it, the Plugin's shares are withdrawn and the owner no longer has the Plugin. In both cases the Plugin and every version it holds are deleted permanently.